A cloud engineer whose company uses Claude Platform on AWS copied a curl command for renaming a Workspace from a friend who calls `api.anthropic.com` with a bearer key. On Claude Platform on AWS, the beta Update Workspace endpoint has a regional host and uses AWS SigV4 request signing:

```bash
curl https://aws-external-anthropic.$AWS_REGION.api.aws/v1/organizations/workspaces/$WORKSPACE_ID \
    -H 'Content-Type: application/json' \
    -H 'anthropic-version: 2026-10-21' \
    --aws-sigv4 "aws:amz:$AWS_REGION:aws-external-anthropic" \
    --user "$AWS_ACCESS_KEY_ID:$AWS_SECRET_ACCESS_KEY" \
    -H "x-amz-security-token: $AWS_SESSION_TOKEN" \
    -H "anthropic-workspace-id: $ANTHROPIC_AWS_WORKSPACE_ID" \
    -d '{"name": "Workspace Name"}'
```

The `--aws-sigv4` and `--user` options sign the POST request with his AWS access key ID and secret. This request also sends his session token in `x-amz-security-token` and an `anthropic-workspace-id` header, along with the version and content type headers. The path after the host matches the Claude API's path, and `$WORKSPACE_ID` identifies the Workspace being updated.